**Two questions that show whether a Claude Code skill works**

Does Claude pick up the skill for the right prompts, and is the result what you expected once it has? These questions have independent answers, so each needs its own measurement when you assess a Claude Code skill. A skill can be invoked and still produce output that misses your intent. For that reason, watching the skill trigger is evidence of discovery alone and can't stand in for a check of the output.